# Glossary: names that appeared in Claude Code 2.1.196 to 2.1.200

These entries explain identifiers and output formats that a user of Claude Code, Anthropic's agentic coding tool, meets in this run of releases.

**`agent_needs_input` and `agent_completed`.** These are the two cases in which background agent sessions in `claude agents` fire the `Notification` hook, added in 2.1.198. The first marks a session that needs input, and the second marks one that has finished. In the same version, background agents launched from `claude agents` began to finish code work in a worktree by committing, pushing and opening a draft PR, where they had earlier stopped to ask.

**`CLAUDE_ENABLE_STREAM_WATCHDOG`.** Setting this variable to `0` disables the streaming idle watchdog. The watchdog has been on by default for all providers since 2.1.196. It aborts and retries once a response stream has gone 5 minutes with no events.

```bash
CLAUDE_ENABLE_STREAM_WATCHDOG=0 claude
```

**`/dataviz`.** Version 2.1.198 added this skill. Its subject is chart and dashboard design guidance, and it comes with a color-palette validator that can be run.

**`Header: value.`** Nested tables are read in this line format in screen-reader output, starting with 2.1.200. Two related improvements shipped with it: decorative glyphs are hidden, and transcript symbols are read as short labels.